Two kinds of entry may come directly before an operator instruction placed in the Claude API `messages` list: a user message, or an `assistant` message whose ending is server-tool use. The first slot, `messages[0]`, is off limits to the instruction. These placement limits govern the mid-conversation system message, an entry written `{"role": "system", ...}` that is available only on models supporting it.